**Limits of stopping a workload authorization grant**

The procedure for stopping workload authorization grants (beta) in self-hosted Claude Managed Agents has three limits. Once the MCP server's entries are removed from the agent, new calls under the grant fail, but a call that is already running can still finish. Until all of your servers have restarted, a held token works again if the entry comes back. The steps also stop only the agent: its author can use other allowed agents.